**Is there a way to stop Claude Code from picking up a configuration change in the middle of a session?**

Use a `ConfigChange` hook. When it exits with code 2, Claude Code blocks the reload that would follow the change. What exit 2 blocks on this event is the reload step, so think of the hook as a gate on whether Claude Code reloads.

There is one exception: `policy_settings`. Exit code 2 doesn't block the reload for a `policy_settings` change, so a `ConfigChange` hook can't be used to hold those back. For other configuration changes, exiting 2 is enough to block the reload.